Loan officers who keep their mortgage pipeline in nCino can manage that pipeline from a conversation with Claude. The plugin that makes this possible appears in the Claude marketplace as nCino Mortgage LO MCP, on a page with an "Add to Claude" button. Its description opens with the sentence "Manage your nCino mortgage pipeline directly from Claude."